# Which activity field answers your question? A guide to Get Activity Summaries

The Claude API endpoint `GET /v1/organizations/analytics/summaries` gives Claude Enterprise organizations one entry per day, given an API key with the `read:analytics` scope. Pick the field by the question being asked.

**How many people used Claude at all?** Read `daily_active_user_count`, `weekly_active_user_count` or `monthly_active_user_count`. They count users with token consumption on the day, over a rolling 7 days and over a rolling 30 days.

**What share of seats is in use?** Choose `daily_adoption_rate`, `weekly_adoption_rate` or `monthly_adoption_rate`. Each divides the matching active user count by `assigned_seat_count` (seats currently assigned to members) and multiplies by 100. These are null on responses scoped to an RBAC (role-based access control) group.

**How many invitations are outstanding?** That is `pending_invite_count`, which is also null when scoped to a group.

**Who is using Cowork?** Every entry includes `cowork_daily_active_user_count`, `cowork_weekly_active_user_count` (7 days) and `cowork_monthly_active_user_count` (30 days).

**How do individual products compare?** Use the optional counts prefixed `chat_` for claude.ai chat, `claude_code_` for Claude Code and `claude_design_` for Claude Design. Each comes in `daily_`, `weekly_` (7-day) and `monthly_` (30-day) forms, such as `claude_design_weekly_active_user_count`. They are left out of the response while the organization's per-product breakdown is not enabled.

**What about Chat and Cowork unified?** The fields are `chat_cowork_unified_daily_active_user_count`, `chat_cowork_unified_weekly_active_user_count` and `chat_cowork_unified_monthly_active_user_count`. The weekly window is 7 days. The monthly window is 28 days, or 30 when the request filters by `rbac_group_id`. Where Chat and Cowork unified is not available, these fields are absent.